**Q: I've maintained packages elsewhere, where a version number is mandatory and author info is a free-form string. Same rules for a Claude Code plugin manifest?**

Both differ. In a Claude Code plugin's `plugin.json`, the `version` field is optional. It has a consequence when you do set it: users stay on that version until you, the plugin author, change the value.

The `author` field says who to credit, and it is written as an object. Inside it, `name` is required, while `email` and `url` are optional. This manifest sets a version and gives the author only the required field:

```json
{
  "name": "my-first-plugin",
  "version": "1.0.0",
  "author": {
    "name": "Your Name"
  }
}
```